**What `ResourceUpdateParams` holds, and what it leaves to the method call**

`ResourceUpdateParams` is the Java parameter object for changing a GitHub repository resource on a Claude Managed Agents session (beta). Its builder receives `.sessionId(...)`, naming the session, and `.authorizationToken(...)`, the new GitHub token. The resource's own ID travels separately, as the first argument of `update`.

```java
import com.anthropic.models.beta.sessions.resources.ResourceUpdateParams;

client.beta().sessions().resources().update(repoResourceId, ResourceUpdateParams.builder()
    .sessionId(session.id())
    .authorizationToken("ghp_your_new_github_token")
    .build());
```

A resource, in this API, is something mounted on the session, such as a repository.